**Four missteps with dynamic workflows, and their corrections**

On Claude Managed Agents (beta), the `multiagent_20261001` block with `workflows` enabled lets an agent write a workflow and start a run of many agents. The four errors below each have a short fix.

**Misstep: suppressing a type error to ship.** An older SDK doesn't recognize the block or the `workflow_run.*` events, and someone adds a cast or switches off the type checker for that line. *Correction:* upgrade the SDK. Where the upgrade is refused, or the types exist in no release yet, construct the request through cURL or `ant` and leave an upgrade note.

**Misstep: not knowing where the block goes in an agent file.** A team that manages its agent with `ant apply` looks for a separate setting. *Correction:* the file's YAML frontmatter holds the same `multiagent` block that the SDK call takes.

**Misstep: borrowing run-style review for a help-desk agent.** Reviewing every item is what lifts the quality of a run, beyond the speed and coverage that parallel reading and combining give. A team concludes that its support agent should have a checker on each reply. *Correction:* that review applies to a run's items. An agent answering one question at a time works out each answer itself, without added checkers or a second model pass, unless the user explicitly asks for a checker.

**Misstep: a time limit with no margin, or with no effect.** One prompt allows 15 minutes for 15 minutes of work, and another asks for 30 hours. *Correction:* runs last 24 hours by default and the agent can only be asked to shorten that. Request a few times the expected duration, below 24 hours, in words like "Give the run a one-hour time limit."